A user troubleshooting delivery in Customer.io might ask Claude, "Why did deliveries drop this week?" For an audience, the request could be "Build a segment of users inactive for 90 days." Email work might start with "Draft a re-engagement email and QA it," and a review with "Analyze last month's welcome automation performance." All four are example prompts offered in the Claude marketplace listing for the Customer.io connector.